Two errors in Enterprise Frontier Safeguards (EFS) can mean the work belongs to the customer. A 404 on a message read leaves the review with the customer when they hold the bucket; when the platform holds it, the platform searches that bucket for the message's Transcript. A 403 on an attempted response means the platform steps back and lets the customer answer, provided the customer reviews that Safety Case from a bucket of their own.